The Compliance API in Claude Enterprise gives an organization programmatic access for three kinds of work: data loss prevention (DLP), eDiscovery, and regulatory needs. Conversations, which are retained according to the organization's policy, can be exported through it. The Compliance API also provides activity logging for security monitoring, and it does so alongside Claude Enterprise's audit logs.